**Q: I thought the Capabilities page in the Claude Console had nothing to do with Managed Agents, since each agent configures its own tools. Right?**

Wrong on that one. The organization's web search and web fetch settings at `https://platform.claude.com/settings/capabilities` apply in Claude Managed Agents sessions as well. Setting `enabled: true` for `web_search` or `web_fetch` in the agent's `agent_toolset_20260401` does not override an admin who has turned that tool off for the organization.

The effect is contained, though. The session is not stopped: each call to the disabled tool returns an error result to the agent, and the session continues. When a correctly configured web tool produces only errors, look at that page or ask your admin whether the tool was switched off.